Kwame, a data engineer, asks Claude about a pipeline in his project and gets an explanation of a function that his team rewrote on Friday. He added the repository to the Claude project several weeks ago and has not touched it since.

Projects that use Claude's GitHub integration need their sync refreshed periodically, so that Claude works with the most up-to-date version of the codebase. Kwame does this with the "Sync" icon in the project. Two moments matter most: before starting a new analysis, and whenever he knows the repository has had significant changes. Friday's rewrite counts as the second kind, and his new question counts as the first. He should sync the project and then ask about the pipeline again, and keep refreshing it from time to time afterward.